How an Anthropic organization came to exist decides whether a company can use it to offer Enterprise Frontier Safeguards (EFS) to its customers on Google Cloud. One made as a company on the Claude Console (platform.claude.com) fits, and one made through Google Cloud Marketplace does not. EFS is in beta, or Preview in Google Cloud's wording. Whoever carries out the platform setup must hold a particular role in that organization: Organization Admin.